One audience, a creative purpose, the blog's identity, a format, the community context and evidence: these are the elements around which a post meant specifically for Tumblr can be planned with a skill available for Claude. Among the 14 Agent Skills in the Claude marketplace plugin "Tumblr Posts Skills - Automations.app", the listing assigns this planning job to tumblr-blog-post-brief.